**I already have the ID of one RBAC role in our Claude API organization. Am I right that I can fetch just that role without pulling the whole list?**

Yes. The Claude API's organization endpoints include Get RBAC Role, which retrieves a single RBAC Role by its ID. Send a GET request with the role's ID in place of the `{rbac_role_id}` path parameter:

```
GET /v1/organizations/rbac_roles/{rbac_role_id}
```

This is a separate operation from List RBAC Roles, `GET /v1/organizations/rbac_roles`, which lists the RBAC Roles in the organization. The trailing ID segment is what distinguishes the two paths: with it, the request retrieves one role.